**We have purchased credits in the Claude Console plus the monthly API credits from our Team plan. Which pool gets used first, and do leftovers roll over?**

The monthly credits go first. For usage they cover, the monthly Claude API credits included with a Max, Ultra, or Team plan are spent before any credits you've purchased. The qualifier matters, because monthly API credits can't be used in Claude Code or the Claude apps, so that ordering doesn't apply there.

Leftovers don't roll over. Any monthly credits still unused expire at the end of each billing cycle. Purchased credits follow a different schedule and expire one year from the purchase date.